**Q: I have a trial's NCT ID and need to see who is eligible. I assume there's a tool that takes the ID directly, so I don't have to search again?**

That's right. The Clinical Trials MCP connector has a tool named `trials_details` that retrieves comprehensive details for a specific trial by its NCT ID, the identifier for that trial. The details include eligibility criteria, outcomes, study design and contact information. It is one of two Clinical Trials tools in the Healthcare MCP Tool Reference that comes with the Prior Authorization Review Skill in Anthropic's anthropics/healthcare repository. The other, `trials_search`, finds trials on ClinicalTrials.gov by attributes such as condition, intervention or phase.